"A judge that doesn't catch breakage isn't a judge," so the final step is to confirm that it passes the original code and fails deliberately broken code. Before that, Claude sorts the existing tests into those expressible as external calls and those tied to internals that won't port. The external-facing ones become assertions runnable on both original and port, checked by adversarial agents for weakening. This three-step recipe for a migration judge comes from Anthropic's July 2026 guide to code migrations with Claude Code.